An in-house litigation team's practice profile needs a picture of its disputes: why the company gets sued, what kinds of matters recur, who is often on the other side, which outside firms handle the work, which fora come up most, where documents are kept and how conflicts are cleared. In Anthropic's claude-for-legal repository on GitHub, the litigation-legal plugin gathers these seven topics during its setup interview, the `/cold-start-interview` skill. They form "Pillar 2 — Landscape" of the in-house path, which is kept litigation-specific while Pillar 0 holds the company profile.